**Is there a real example of a Lindy agent doing sales outreach? How many meetings did it book?**

Anthropic's Lindy case study describes one SaaS startup that used a Claude-powered Lindy agent to identify leads and personalize the initial outreach. The agent booked 40+ meetings monthly. With that early prospecting handled by the agent, the startup's sales team was free to concentrate on high-value conversations and strategic account development. Lindy is a platform for building AI agents that work with human teams, and this startup is the case study's example of its go-to-market workflows category.